**How to supply your own HTTP client to an Anthropic SDK**

The Anthropic SDK sends its requests through an HTTP client, and you can substitute your own. Make the substitution at the moment you create the SDK client, using the setting for your language.

| SDK language | Setting at client creation |
| --- | --- |
| Python | `http_client` |
| TypeScript | `fetch` |
| C# | `HttpClient` |
| Go | `option.WithHTTPClient()` |
| Java | `ClientOptions.builder().httpClient()` |
| PHP | `requestOptions: ['transporter' => $httpClient]` |

Ruby has no row in the table because the Ruby SDK is the exception to this kind of replacement. There, `Anthropic::Client.new` accepts a `proxy` option.

**Check what happens to your middleware.** Middleware is the SDK's hook for running your code before a request goes out and after its response comes back. Replacing the HTTP client leaves that hook in place. Every registered middleware runs its outbound ("before") code first, and only then does the request arrive at your HTTP client.

In Python, the two settings can be passed together. Here `my_http_client`, `first` and `second` are objects you have already created:

```python
from anthropic import Anthropic

client = Anthropic(
    http_client=my_http_client,
    middleware=[first, second],
)
```

**Know the path a request takes.** Middleware runs in registration order, with each one wrapping the next. On the way out, the request goes through `first`, then `second`, then `my_http_client`. On the way back, the response passes `second` and finally `first`. If either middleware replaces the request, the custom HTTP client receives it after that replacement has happened.